An engineer architecting an autonomous AI system on the Claude API may need to run operations in parallel, chain operations together, route work conditionally and debug the result effectively. These patterns of parallelization, chaining and routing appear in the Claude Academy course "Building with the Claude API", which addresses deterministic workflows as well as flexible agent systems and is retiring soon. The part devoted to them is called "Agents and workflows".